Ben Lafferty, a Staff Engineer at Shopify, gave several assessments of Claude Opus 4.6 in Anthropic's February 9, 2026 article on early access. He said, "Instruction following is significantly improved." He called Claude Opus 4.6 the first model from Anthropic that feels like a true collaborator in his day-to-day work, and he said the time horizon of tasks he can hand off to the model continues to grow.